**Q: Our code calls the Claude API from three places: my laptop, our CI pipeline and an iOS app. Should all three authenticate the same way?**

Pick the method separately for each, based on where the code runs.

* **Your laptop:** sign in with the CLI by running `ant auth login`.
* **CI, or a server with an identity provider:** use Workload Identity Federation.
* **Anywhere else:** use another method. App Attest is an option for an iOS or macOS app, and a Developer API key is another.

One more case applies if you reach Claude through a cloud platform instead of the first-party Claude API: there you use that platform's own credentials.